**Start from what the company will actually use**

Suppose an approved Claude Platform company only wants its eligible **Internal use** organizations to call supported Covered Models under their existing Legacy zero data retention. The data retention exemption provides that, and those organizations get it with or without any acceptance. The answer changes once the company wants Enterprise Data Controls or Enterprise Frontier Safeguards (EFS), which is in beta. Either one calls for accepting the EFS terms, a commitment the company has no way to take back on its own.